**I keep seeing "Plugins" in Claude's sidebar where I'm sure it used to say "Customize." Did Customize get removed?**

It was renamed. Customize now reads Plugins in three places: the sidebar, the chat menu, and settings. The new name comes with a layout change. Claude used to have separate Skills, Connectors, and Plugins tabs, and a single Plugins page replaces them, so you find, add, and manage all three types from one place.

Timing depends on your plan. Free, Pro, Max, and Ultra plans have the Plugins page now. Team plans get it gradually starting November 30, 2026, and Enterprise plans follow in the weeks after that. The page is available on the web and in the Claude Desktop app.